`tasks.requests.*`, `tasks.cancel` and `tasks.list` are legacy capability declarations from the experimental `2025-11-25` tasks feature of the Model Context Protocol (MCP). None of them is part of the Tasks extension. SEP-2663 (created 2026-04-27) places two obligations on servers that previously advertised them. They MUST migrate to declaring `io.modelcontextprotocol/tasks`, and they MUST NOT continue advertising the legacy capabilities under any protocol version that includes the extension, such as `2026-06-30`.